# Glossary: Terms Behind Claude's Multilingual Availability

**Multilingual support.** Claude's ability to process input and generate output in most world languages that use standard Unicode characters. Performance varies by language and is particularly strong in widely spoken ones.

**Always on.** The state of multilingual support in each API that carries it. Two APIs qualify, the Messages API and Managed Agents, and the capability is always on in both. A developer still states the target language explicitly in production, most reliably in the system prompt, because that instruction controls which language the reply uses.

**Messages API.** The API called with `client.messages.create` in the Python SDK. It is the one API through which multilingual support is listed on every supported platform, which makes it the common denominator for a team deploying in several places.

**Managed Agents.** The second API with multilingual support. Its listing is narrower and covers exactly three platforms: the Claude API, Claude Platform on AWS, and Claude Models on Google Cloud (Anthropic managed).

**Claude API.** One of the seven supported platforms. Multilingual support has the status Available here for all models, through the Messages API and through Managed Agents alike.

**Claude Models on Google Cloud (Anthropic managed).** A platform whose multilingual coverage matches that of the Claude API: all models, reachable through either the Messages API or Managed Agents. It should be distinguished from Claude Models on Google Cloud (Google managed), where the Messages API alone is listed for multilingual support.

**Available.** The status shown for every platform and API pairing that lists multilingual support. In each such pairing, the status applies to all models.